**Authentication for List Federation Issuers**

List Federation Issuers (`GET /v1/organizations/federation_issuers`), a beta organization endpoint of the Claude API, requires an OAuth access token with the `org:admin` scope. The token can come from one of two places. The first is this login command:

```bash
ant auth login --scope org:admin
```

The second is a workload identity federation (WIF) rule. Admin API keys are not accepted by this endpoint.